The `multiagent` setting block of a Claude Managed Agents (beta) agent grants availability only. Enabling subagents, dynamic workflows (agent-written programs that the server executes as background workflow runs) or an advisor model lets the agent use that approach, but the agent determines when to do so. Developers can guide and narrow the choice in two ways: state in the system prompt when a workflow run should be used, and limit the agent to agents that they list. Amazon Bedrock takes only the `coordinator` type and offers no advisor models.